**Raised the cap on a budget-paused Claude Managed Agents session. How do I tell that it resumed, and when it's done?**

Reopen the session's event stream and watch three event types. A `session.status_running` event signals the resume, `agent.tool_use` events show the continued work, and `session.status_idle` with a `stop_reason.type` of `end_turn` means the agent finished. An idle event with `budget_reached` means the cap fired first.

In the Python SDK (`anthropic>=0.121.0`, beta `managed-agents-2026-04-01`), with `session` as the session whose budget you raised:

```python
import anthropic

client = anthropic.Anthropic()
BETAS = ["managed-agents-2026-04-01"]

with client.beta.sessions.events.stream(session.id, betas=BETAS) as stream:
    for ev in stream:
        if ev.type == "session.status_running":
            print("[resumed]")
        elif ev.type == "agent.tool_use":
            print(f"[{ev.name}]")
        elif ev.type == "session.status_idle":
            print(f"[idle] stop_reason={ev.stop_reason.type}")
            break
```

In the Claude Cookbook budget example, the resumed session ended with `end_turn` at a list cost of $1.83 under a $5.00 cap.